**Code review: `validate-readonly-query.sh`**

This script is the `PreToolUse` hook for `db-reader`, a Claude Code subagent that queries databases through Bash. Its job is to decide whether a Bash call gets blocked.

```bash
#!/bin/bash
INPUT=$(cat)

COMMAND=$(echo "$INPUT" | jq -er '.tool_input.command // ""') || { echo "Blocked: can't read hook input" >&2; exit 2; }

if [ -z "$COMMAND" ]; then
  exit 0
fi

if echo "$COMMAND" | grep -iE '\b(INSERT|UPDATE|DELETE|DROP|CREATE|ALTER|TRUNCATE|REPLACE|MERGE)\b' > /dev/null; then
  echo "Blocked: Write operations not allowed. Use SELECT queries only." >&2
  exit 2
fi

exit 0
```

**Input.** `cat` is the right way to start, since hook commands receive their input from Claude Code as JSON over stdin. The `jq` filter then selects `.tool_input.command`, the command under inspection.

**Bad input versus absent command.** The script treats these two cases differently. When `jq` can't read the input, the call is blocked with `Blocked: can't read hook input`. When the input is readable but has no command, `// ""` produces an empty string, and the `-z` test exits 0 without blocking.

**Matching.** The `-i` flag makes the search ignore case, and the `\b` boundaries restrict it to whole words. Nine keywords are covered: INSERT, UPDATE, DELETE, DROP, CREATE, ALTER, TRUNCATE, REPLACE and MERGE.

**Signalling.** Both blocking paths send their text to stderr with `>&2` and exit 2. That combination stops the tool call and returns the text to Claude. The `exit 0` paths do not block.

**Remaining gap.** A write that contains none of the nine words reaches the final `exit 0`. Approve this script only together with a read-only database user for the connection.